Signature verification of a Claude Managed Agents workload authorization grant (a short-lived agent JWT, in beta by request) uses the issuer's key that the `kid` header identifies. The grant's `alg` must be equal to the `alg` of that key, which is `ES256` at present. An authorization server must never accept a grant that uses `none` or an HMAC algorithm.